Four actual years followed by five estimated years give nine annual columns: 2021A, 2022A, 2023A and 2024A, then 2025E, 2026E, 2027E, 2028E and 2029E. The suffix A marks an actual year and E marks an estimate. This column layout recurs across the operating expense templates, the income statement template and the cash flow statement template in Task 2, Financial Modeling, of the initiating-coverage skill in the equity-research plugin of Anthropic's financial-services repository.